An invoice-scanning vendor gave a landscaping firm a single key and the instruction "send it as the user, leave the password empty." The firm's developer began encoding an authorization header by hand so that Claude could call the service.

The Claude Tag API, in beta for Claude Enterprise organizations only, has a type for this. A `basic` credential sends a username and password with HTTP Basic authentication. Both `username` and `password` are required and secret. Some services take their API key in `username`, as this vendor does, and `password` may be an empty string, though the field still has to be present:

```json
{
  "type": "basic",
  "username": "YOUR_API_KEY",
  "password": ""
}
```

That object is the `auth` field of the Bundle credential, next to `display_name` and `allowed_hosts`.